**Who puts a GitHub repository into the sandbox?**

An agent is asked to fix a bug in a repository, yet no checkout of that repository shows up where its tools run. With Claude Managed Agents, a beta on the Claude API and Claude Platform on AWS, this is expected whenever the sandbox is self-hosted: neither repositories nor individual files are mounted there by Anthropic. The developer who operates the self-hosted sandbox has to stage any session-specific content into it.